A mocked email needs recipients, a subject and a body, so `to`, `subject` and `body_markdown` are mandatory, while `cc` and `attachments` (paths under `/mnt/session/outputs/`) may be omitted:

```jsonc
// email.create_draft / email.send
{"type":"object","required":["to","subject","body_markdown"],"properties":{
  "to":{"type":"array","items":{"type":"string"}},
  "cc":{"type":"array","items":{"type":"string"}},
  "subject":{"type":"string"},
  "body_markdown":{"type":"string"},
  "attachments":{"type":"array","items":{"type":"string"},"description":"Paths under /mnt/session/outputs/"}}}
```

A mocked Slack message needs only `channel` and `text`, plus `thread_ts` if it replies in a thread. These are the `email.create_draft` / `email.send` and `slack.post_message` templates in Anthropic's launch-your-agent skill for Claude Code.